On her old machine, a data engineer connected Claude to a local database tool and blocked the action that deletes tables. She is now importing her export file into Claude Desktop on third-party (3P) on a new machine and assumes that the block travels with it.

It doesn't. The connection is a local MCP server, and tool permissions aren't imported, so blocks that she set on tools on the old device don't apply on the new one.

After she confirms that the export file is her own, a second dialog lists up to five local MCP servers for each import, with their full commands and environment variables. Claude Desktop tries right away to start the servers that she adds, so she should read each command and keep the missing block in mind before adding the database server.